After an afternoon of uncommitted edits in an isolated Claude Code checkout, Marcus sees `Refusing to use <path> as an isolation worktree`, along with advice to recreate it. He fears that the afternoon's work has been wiped.

It has not. When Claude Code refuses a worktree, the separate git working directory a session or subagent edits in, it does not remove that directory. The folder may contain work, so Claude Code leaves it where it is on disk.

Marcus first matches the ending of the message to its recovery, because some refusals call for a path change or a repair of the main checkout instead of recreation. If recreation is the right step, he opens the old directory, copies out the changes he needs, and only then recreates the worktree.